**Q: We're scripting ticket type setup for Zoom Events. What do we request to list, create, change and delete ticket types?**

Four granular OAuth scopes cover those operations. As listed in the scopes reference of the partner-built Zoom plugin in Anthropic's knowledge-work-plugins repository, "List ticket types" uses `zoom_events:read:list_ticket_types` and "Create an event ticket type" uses `zoom_events:write:ticket_type`. "Update ticket type for an event" takes `zoom_events:update:ticket_type`, and "Delete a ticket type" takes `zoom_events:delete:ticket_type`. Each is also available with an `:admin` suffix, for example `zoom_events:write:ticket_type:admin`. Registration questions for a ticket type sit in the same Ticket Types group but have scopes of their own.